**Pinning `subject_prefix` to one Kubernetes service account**

`subject_prefix` is the field in a Workload Identity Federation rule's `match` block that checks the `sub` claim of a Kubernetes service account token before it is exchanged for Claude API access. For a narrow scope, give it the full `system:serviceaccount:<namespace>:<name>` value and leave off the trailing `*`. This pins the namespace and the service account name together.

```json
{
  "match": {
    "subject_prefix": "system:serviceaccount:inference:inference-worker",
    "audience": "https://api.anthropic.com"
  }
}
```